Asked to recommend a single AI model for the whole company, an IT strategist at an insurance broker suspects that one size will not fit every workflow. He looks for how a larger firm decided.

Anthropic's case study on Carvana, the online car retailer, describes a mixed approach. Carvana's internal testing group, the Pathfinders, had been testing Claude models since Sonnet 3.5, using them for coding and other complex, multi-step work. At the time of the case study, Claude Tag, Anthropic's agent in Slack, defaulted to Opus 5, which Carvana found very well-suited to the range of tasks run through Tag. Across the company, though, teams used Opus, Sonnet, and Haiku based on the needs of each workflow, so the choice followed the job.